**Worked example: a board on its way to being ordered**

A hobbyist has finished a small circuit in KiCad and plans to order the printed circuit board. Before placing the order, she adds PCB Checker for KiCad to Claude. The plugin appears in the Claude marketplace on claude.com and exists for this moment: reviewing a KiCad PCB or schematic ahead of ordering the board.

She tells Claude she is about to order and asks about the DRC and ERC findings, meaning the results of the design rule check and the electrical rule check. Both parts of her request match the description of kicad-checks, one of the plugin's components. It is meant for use before a KiCad board or schematic is checked, before a PCB is ordered, and whenever someone asks about DRC or ERC findings, Gerber files, drill files or a parts list from a KiCad design.

Once the checking is done, she wants files. According to the plugin's listing, Claude can export several outputs from a KiCad design: Gerber and drill files, a schematic PDF, a picture of the board, or a parts list. She asks for the Gerber and drill files and the parts list, and she requests the schematic PDF and the board picture as well so that she has them for her own project folder.